Ruling out self-defined agents completely takes more than one change when a `multiagent_20261001` agent in the Claude Managed Agents beta has dynamic workflows turned on. Setting `subagents.inline_agents` to `{"type": "disabled"}` covers the subagent side, but workflow runs have a separate setting. The workers for those runs get named in `workflows.predefined_agents`, and the remaining switch to set to `{"type": "disabled"}` is `workflows.inline_agents`.